How does a team withdraw Claude API access from one Google Cloud environment without interrupting the others? The answer is arranged in advance, when Workload Identity Federation (WIF) is configured. WIF lets Google Cloud workloads trade Google identity tokens for Claude API access tokens, and each trade is authorized by a rule on the Anthropic side. If App Engine production and App Engine staging are each authorized by their own rule, revoking the staging one leaves production unaffected, and the reverse also holds. The resource to add for every environment is a separate federation rule.